**Why no local transcript remains after loading a session from a store**

After a Claude Agent SDK run that loaded its history from external storage, no local transcript from that run is left on disk. The TypeScript and Python SDKs place the retrieved transcript in a throwaway directory, aim the subprocess at it with `CLAUDE_CONFIG_DIR`, and remove the whole directory at the end, including what the run itself wrote. The durable record exists only in the backend. This is the path taken when a `SessionStore` returns a transcript for a resume.